Keeping requirements intact as they pass among developers, compliance teams and healthcare professionals was the purpose behind one part of Medgate's Claude Code pilot. Business analysts turned stakeholder requirements into technical specifications with Claude. An analyst quoted in Anthropic's case study on the telemedicine company credited Claude with suggesting edge cases that analysts might miss and with making sure the specs account for regulatory scenarios.